During a scan, the Claude Security plugin for Claude Code treats what the repository says as evidence rather than instruction. Code, comments and any `CLAUDE.md` file in the tree are read as data under review. If some text is addressed to the scan, the plugin notes it rather than obeying it. The plugin's README says that under the trusted-code model this keeps the work anchored to the evidence, and it warns that the behaviour is not a defense against a hostile repository.